**`BetaConnectorRequest`**

`BetaConnectorRequest` is the Connector Request object of the Claude API's beta Connectors API, and it is what the Deny Connector Request endpoint returns. It gathers into one object the requests that the organization's current members made for one directory connector. The object has no ID of its own. It is addressed by `directory_connector.id`, the ID of the connector's listing in the connector directory. The Connectors API is for Claude Enterprise organizations only, so Claude Platform (Claude Console) organizations and organizations with HIPAA readiness enabled cannot use it.